# Questions and answers: the closed Claude Science app and HIPAA organizations

**What happened to the standalone Claude Science desktop app?**

It has closed. Claude Science, the beta set of scientific research tools, has moved into Claude and is now something you turn on there. People who used the app can add their work to Claude at claude.ai/move-claude-science.

**Our organization has HIPAA compliance enabled. Must we turn on Claude Science so that members can bring their work over?**

No. A HIPAA organization can let members add their work from the standalone app without turning on Claude Science. Members have until March 31, 2027 to do it.

**Does our Business Associate Agreement (BAA) cover Claude Science?**

It doesn't. Claude Science is not HIPAA eligible, and the lack of BAA coverage extends to the files that people add and to the code that Claude runs on Anthropic's servers. Protected health information (PHI) must stay out of Claude Science, and access should be limited to members who don't use PHI in Claude.

**Can a HIPAA organization turn it on anyway?**

An Owner can choose to, where Claude Science is available, and the organization carries the risk. Several prerequisites come first, starting with the unified HIPAA configuration, which can't be undone once applied. The final step is for an Owner to select **Set up** in **Organization settings > Claude Science**, accept the notice, and decide who gets access.